`supplier-escape-to-alternate-source` is Chain 5 of the Claude for Manufacturing plugin, and its members are `ncr-writeup`, `root-cause-capa` and `supplier-quote-request`. It has two metrics. Escape response time is owned by `ncr-writeup`. Time from escape to alternate-source RFQ (request for quote) issued is owned in two segments: detection and investigation belong to `ncr-writeup` and `root-cause-capa`, while the sourcing handoff belongs to `supplier-quote-request`. An escape means nonconforming parts found at or past a customer.